**Three work-product tools in Litigation Legal, compared**

The Litigation Legal plugin for Claude goes beyond portfolio management. Its marketplace listing says it also does claim charts (patent and civil), chronologies, deposition prep, privilege logs and brief drafting. Three of those tasks match included items by name, and the table sets them side by side.

| Item | Action | Output | Stated features |
|---|---|---|---|
| `chronology` | Build or update | A chronology | Dated events extracted, de-duplicated, and tagged by significance |
| `claim-chart` | Build or review | An element chart | Every cell pin-cited; gap detection |
| `brief-section-drafter` | Draft | A brief section in house style | Every fact cited, every case checked |

`chronology` draws on declared document sources and uploads. The significance tags that it puts on events follow the matter theory.

`claim-chart` produces two kinds of element chart. A patent claim chart may be for infringement, invalidity, or review, and a civil element chart may cover any cause of action or defense. A pin cite points to the exact place in a document that supports an entry.

`brief-section-drafter` keeps its draft consistent with the case theory and ties every argument to that theory. The listing says to use it when the user says "draft the [section]".

Theory guides two of the three: the chronology's tagging and the brief section's arguments. Citation also links two of them, since the chart cites each cell and the brief section cites each fact.